Port 8410 is the default for the listener that a self-hosted Claude Managed Agents server opens for the egress gateway, an optional proxy between your sandboxes and the internet. The listener stays off until you turn it on. Once on, it binds every interface and asks for the gateway's key. It speaks plain HTTP, and its answers carry stored credential values. The Compose stack and the server Helm chart allow only the gateway to reach it; any other way of running the server needs the same restriction from you.